**What a user profile does for a customer's EFS storage**

A user profile is what binds an Enterprise Frontier Safeguards (EFS) bucket on Claude Platform to a single customer of your organization. You name it at the moment you connect the bucket, either by selecting it in the Claude Console or by sending its ID as `user_profile_id` in the Admin API request. That moment is the only opportunity, since a connected bucket can't be given a profile afterward. Leave the profile out, and data from other customers can end up in that bucket.